On Monday morning, several analysts told Tomás that his reporting plugin for Claude Code had stopped working, although he hadn't touched it in weeks. His plugin calls a tool on the MCP server of another team's data-warehouse plugin, and that team had just shipped a release that renamed the tool.

The cause lies in how Tomás declared the dependency, meaning the other plugin that his relies on. He listed it by name only, and in Claude Code a dependency without a version constraint accepts any new release. When a release renames an MCP tool that the plugin calls, the plugin breaks for everyone who updates. The fix is to replace the bare name in the `dependencies` array of `.claude-plugin/plugin.json` with an object holding `name` and a tested `version` range, such as `~2.1.0`.